A trivia night question generator used to cap Claude's reasoning with a fixed number of tokens. While updating it, the developer switches the thinking type but leaves the number in place:

```json
{"thinking": {"type": "adaptive", "budget_tokens": 4000}}
```

The Claude API answers with a 400 `invalid_request_error`:

```text
thinking.adaptive.budget_tokens: Extra inputs are not permitted
```

Adaptive thinking, in which Claude skips thinking on requests it can answer directly, takes no token budget. The developer removes `budget_tokens`:

```json
{"thinking": {"type": "adaptive"}}
```

Effort is the setting to use instead. Lower effort suits simple trivia questions, and higher effort suits those that need more reasoning, though no effort level guarantees a thinking block. Comparing `usage.output_tokens_details.thinking_tokens` before and after shows the effect. Changing the top-level effort in the middle of a conversation can make cached content stop matching.